Listing SIP phones and changing them are split between two admin-level Zoom classic OAuth scopes in the Zoom plugin's classic scopes reference. For all users, listing alone belongs to `sip_phone:read:admin`, while enabling, updating and deleting belong to `sip_phone:write:admin`, whose associated APIs omit List SIP phones. For sub accounts, one scope carries List SIP phones, Enable SIP phone, Update SIP phone and Delete SIP phone together, and that scope is `sip_phone:master`.